Tracking an organization's usage and costs on Claude Platform can be done through either of two similarly named APIs, so the names need care. The legacy one is the Usage and Cost API. The other, still in beta, serves usage at `/v1/organizations/analytics/usage` and costs at `/v1/organizations/analytics/cost`. Its name adds one word: the Usage and Cost Analytics API.